Months into a kitchen remodel, a homeowner's conversation with a renovation-planning assistant has grown long. The developer uses Claude API compaction, which writes a summary of the conversation, and overwrites the stored history with whatever the call returns. One day a project's history is replaced by nothing.

Safeguards apply to the call that writes the summary, and they can decline it. In that case `stop_reason` is `refusal` and no summary exists. With threshold compaction, the response still has a `compaction` block, but the block's `content` is `null`, so the presence of the block proves nothing. A backup model doesn't step in either, because no fallback runs for a declined summary.

The storage code should check `stop_reason` before replacing anything. When the value is `refusal`, it keeps the original messages.